**Q: Where does the rupee figure in MyBills AI come from? Do I key it in, or can it be edited along the way?**

According to the MyBills AI listing in the Claude marketplace, the amount always comes from the billing company and is never typed or changed. What you supply is the information that identifies the bill: the bill type or company (or a photo or PDF of the bill), your choice from the numbered list of companies, and the number printed on the bill. The plugin fetches the bill from the company and shows its amount. When the bill is due, you pay it on recip.to through the link that ends the reply.